Some tool results in a Claude agent loop are followed by reasoning and others by an immediate next call. That variation comes from the model's own judgment: a supported model such as Claude Fable 5.2 determines when a result deserves more thought. It has this discretion because between-call reasoning, named interleaved thinking on Claude Platform, is a part of adaptive thinking.